**Q: Does the Zoom plugin's GTK example for Linux just call `gtk_widget_queue_draw` directly inside the frame callback?**

Not directly. The GTK renderer in the Zoom plugin's Video SDK Linux guide schedules the redraw on the main thread instead. After converting each frame from YUV to RGB in `onRawDataFrameReceived`, it calls `g_idle_add` with a small callback, and that callback is what calls `gtk_widget_queue_draw`. The callback then returns `G_SOURCE_REMOVE`.

```cpp
// Trigger redraw on main thread
g_idle_add([](gpointer user_data) {
    gtk_widget_queue_draw((GtkWidget*)user_data);
    return G_SOURCE_REMOVE;
}, drawing_area_);
```

Here `drawing_area_` is the `GtkWidget*` given to the renderer's constructor. It is passed as the user data and cast back to a widget pointer inside the lambda.